Roughly 95% Claude-written code, and a new hire who shipped 40+ substantial pull requests within six weeks: Anthropic's customer case study of the voice AI company Deepgram gave both figures. The 95% share was an approximate number for a single team. That team was the restaurant and drive-thru group, which the case study identified as Deepgram's most productive engineering team.